A communications specialist at a cancer center heard about new Claude tools for design work, presentations, and documents. She searches her work account for them ahead of a fundraising event, finds nothing, and asks IT to flip whatever switch is needed.

She is looking for Claude Design, Claude Slides, and Claude Docs, all three of which are in beta. Her employer runs a HIPAA-ready Claude Enterprise organization, and these three products are not available yet for HIPAA-ready organizations. This differs from features such as Skills or Claude in Chrome, which are off by default in HIPAA-enabled organizations but can be turned on by an Owner.

Anthropic's Business Associate Agreement (BAA), which covers its HIPAA-ready services, also excludes Claude Design, Claude Slides, and Claude Docs as beta features. IT can tell her to plan the event materials without them for now.